An administrator at a biotech startup offers three Claude models through Microsoft Foundry. She wants proof that the provider vets Claude's actions for each one.

This matters for Auto mode in Claude Desktop on 3P (Claude Desktop with a third-party inference provider), where a safety check reviews actions. Claude Code's built-in check ends on February 16, 2027, leaving only the provider's review. Before then, she starts a Code session in Auto mode on one device for each model that users can select, then reads the diagnostic report. The test passes when the report shows a `verdict` line and no `no_verdict` line.

She can skip any instruction about the **Server-side Auto mode checks** setting, which has no effect with Microsoft Foundry. Where the test results say to check a gateway, that means the proxy set with a base URL key such as `inferenceFoundryBaseUrl`, if she uses one.